**Deploying the local Microsoft 365 connector**

The local Microsoft 365 connector for Claude Desktop on 3P is deployed differently depending on where it was configured. In the Enterprise Admin Console, selecting **Save changes** deploys the configuration. In Claude Desktop's in-app configuration window, the admin selects **Test this connection**, which verifies that the server starts and lists its tools, then selects **Save Changes**. After that, the configuration still has to be deployed through the organization's device-management tool.